**What's behind "This session belongs to a different organization than required"?**

*We run Claude Code in a self-hosted environment. I figured this was a repository or branch problem, so I've been digging through checkout settings with no luck.*

You're looking in the wrong area. In a Claude Code self-hosted environment, `This session belongs to a different organization than required` relates to the `forceLoginOrgUUID` setting, so read the Claude Code documentation for that setting.

Repository and branch problems have their own wording in self-hosted environments, such as `This session's branch or tag couldn't be found` and `This session's repository couldn't be prepared`, and those are covered by self-hosted environment troubleshooting. For the organization message, the identifier to search for is `forceLoginOrgUUID`.